"It's all AWS, so the models should match," says a manager at a solar-panel installer whose quoting assistant handles long design conversations. The developer wants Claude Opus 5.6 to condense early site details while the reasoning in recent turns stays usable, and finds that the two AWS routes are not interchangeable.

The feature is compaction and preserved thinking, in beta through the Messages API with the `compact-2026-09-04` header. The API summarizes older messages, and thinking blocks in the turns kept afterward can stay valid. Claude Platform on AWS supports it for Claude Fable 5.2, Claude Opus 5.6 and Claude Sonnet 5.6, whereas Amazon Bedrock lists none of those three.

Both routes share Claude Fable 5.1, Claude Opus 5.5, Claude Sonnet 5.5 and Claude Haiku 5.5. Keeping Claude Opus 5.6 points to Claude Platform on AWS, and staying on Amazon Bedrock means choosing among the shared four.